# Tracing Claude API activity with OpenTelemetry

OpenTelemetry export gives you visibility into the work that the Claude API performs on your behalf. The API can emit a span for every model request and for every tool use that it runs. Traces of Messages API requests and Managed Agents sessions then appear in your observability platform, and your application code stays as it is.

The piece of configuration that turns this on is called a *destination*. A destination answers two questions for the API: where your observability platform's OTLP endpoint is, and how to authenticate with it. For the second question you supply credentials for that endpoint, such as an API key issued by the observability platform.

The feature has stable status on three platforms:

- Claude API
- Claude Platform on AWS
- Claude Models on Google Cloud (Anthropic managed)

Creating a destination sets up a flow of data to a third party. Anthropic sends traces of the Claude Platform activity in your organization to the OTLP/HTTP endpoint that you named, in accordance with your provider terms and access controls. Once the traces are delivered, they live outside Anthropic. The service that you chose holds them, and its retention rules and access controls apply from then on.

Not everyone in an organization can set this up. In a Claude Console organization, the admin role is what allows a person to add a destination or change an existing one. Someone with the developer role can view destinations.